The chronology skill in the litigation-legal plugin of Anthropic's anthropics/claude-for-legal repository describes the rule for England and Wales by reference to CPR 31.22. According to the skill, documents obtained through disclosure are subject to the implied undertaking, which limits their use to the proceedings in which they were disclosed. It lists three exceptions: the court grants permission, the disclosing party consents, or the document has been read in open court. The skill states that using such documents without permission for a different matter, a different claim or a commercial purpose is a contempt.